**No `fallback` block in the response, so Fable 5.2 answered it itself, right?**

That conclusion isn't safe. With the Claude API's beta server-side refusal fallbacks, a `fallback` content block marks a point where a model ran and declined during this turn. Sticky turns carry no such block, so checking for blocks misses them. The served-by signal lives in the usage data. In Python:

```python
fallback_ran = any(
    entry.type == "fallback_message" for entry in response.usage.iterations or []
)
if fallback_ran and response.stop_reason != "refusal":
    print(f"Served by {response.model}")
```

Keep both conditions. A `fallback_message` entry shows that a fallback ran for your `claude-fable-5-2` request, but the fallback model can itself refuse. The `stop_reason` test rules that case out before you credit `response.model` with serving the reply.